**Fast mode, effort, thinking and adaptive thinking**

Fast mode (`speed: "fast"`) uses the same Claude Messages API endpoint, `/v1/messages`, with faster inference, and zero data retention (ZDR) applies whatever the speed setting. Fast mode is eligible for HIPAA readiness as well as for Legacy ZDR and the beta Enterprise Frontier Safeguards ZDR. Effort (`effort`), thinking (`thinking`) and adaptive thinking carry the same two "Yes" ratings. Thinking titles are the exception within thinking, because they aren't HIPAA eligible.